What exactly did the customer say about delivery dates? Lena manages accounts for a packaging supplier, and a colleague who took last month's call is on leave. She would rather read the words than rely on anyone's memory. Her company keeps its customer relationships in Attio, a CRM (customer relationship management system).

According to the Attio listing in the Claude marketplace, the Attio integration offers what the listing calls meeting intelligence. It describes three parts: searching call recordings, accessing transcripts, and surfacing key insights.

For Lena, that means adding the integration through the listing's "Add to Claude" button, searching the call recordings from Claude, and opening the transcript of the call in question. The tools named in the listing include search-call-recordings-by-metadata, get-call-recording and search-meetings.